No Anthropic SDK appears anywhere in a city library's catalogue backend. Its Go code reaches the Claude API through an in-house HTTP client shared by every outbound integration, and it uses Claude to write book blurbs. The team traces its own handlers with OpenTelemetry and wants the Claude API's spans in those same traces.

For raw HTTP or any other client, the connection is made by injecting the active span's trace context into the request headers. One line from the `go.opentelemetry.io/otel/propagation` package does it:

```go
ctx, span := otel.Tracer("my-service").Start(ctx, "write_blurb")
defer span.End()
// build req for the Claude API, then:
propagation.TraceContext{}.Inject(ctx, propagation.HeaderCarrier(req.Header))
```

The `ctx` argument is the context carrying the active span, here the one returned by `Start`. `propagation.HeaderCarrier(req.Header)` points the injection at the headers of the outgoing request, so the line runs before that request is sent.